**Three beta identifiers sent together**

Code execution, the Files API and Skills each appear as a beta identifier when the Claude Cookbook notebook "Claude Skills for financial applications" (October 15, 2025) asks Claude to build financial documents. The strings are `code-execution-2025-08-25`, `files-api-2025-04-14` and `skills-2025-10-02`, and the notebook sends all three with its Skills requests instead of the Skills identifier alone. In the Anthropic Python SDK they are given as a list to `client.beta.messages.create`, in the argument named `betas`.